A small office display at a greenhouse-automation company has room for ten names, and the script feeding it just pushed out the whole staff list. The developer had passed `limit=10` and taken that as a ceiling.

In the Python SDK, `limit` on these Claude Platform Admin API list calls is a page size. A `for` loop over the result requests more pages automatically until the list runs out. That holds for `client.organization.users.list`, `client.organization.invites.list`, `client.organization.workspaces.members.list` and `client.organization.api_keys.list`.

To stop at ten, the code has to end the loop itself:

```python
import anthropic

client = anthropic.Anthropic()

for count, user in enumerate(client.organization.users.list(limit=10), start=1):
    print(user.email)
    if count == 10:
        break
```

A job that needs every member can keep `limit=10` and drop the `break`, since the plain loop already walks through all pages.